**Q: We haven't committed to a model yet and are still weighing Claude Opus 4.6 for our app. My understanding is that the Shortcut and Hex webinar is aimed at teams like ours too, and not just people who have already shipped. Is that right?**

Yes. Anthropic addresses "Building Products on Claude Opus 4.6 — A Customer Success Story with Shortcut and Hex" to two audiences: people evaluating Claude Opus 4.6 for their product, and people who are already building on it. A team still deciding falls into the first group. Anthropic says the on-demand session gives viewers "concrete, practitioner-level insights you can use immediately," drawn from product builders at Shortcut and Hex who work with Opus 4.6 in production and from an Anthropic team member.